Retrieving a thread in Zoom Team Chat is a read action, while reactions and read status count as updates. The Zoom plugin for Claude in `anthropics/knowledge-work-plugins` gives a plain granular OAuth scope and an `:admin` variant for each of these endpoints. A thread is fetched under `team_chat:read:thread_message`. Switching a message between read and unread falls under `team_chat:update:message_status`. A reaction to a chat message falls under `team_chat:update:message_emoji`.